Enum-like classes in the Anthropic Java SDK, `Model` and `AnthropicBeta` among them, are open classes instead of closed Java `enum` types. The design protects applications from runtime exceptions that a plain `enum` could cause if the Claude API were updated to respond with a value the SDK had never seen. Openness also means each class has an `of(String)` factory that takes any string:

```java
import com.anthropic.models.beta.AnthropicBeta;
import com.anthropic.models.messages.Model;

Model model = Model.of("some-new-model");
AnthropicBeta beta = AnthropicBeta.of("some-new-beta-2026-01-01");
```